**Q: Godot Game Design plugin for Claude: it's a single component with no outside service involved, right?**

No on both counts. The Godot Game Design plugin in the Claude marketplace includes two components, and one of them connects to an external address. The first is Pagespool Game Builder for Godot, which connects to api.pagespool.com. The second is named godot-game-design, and its description says to use it when someone wants a game, a mechanic or a script made with Godot or GDScript, among other Godot requests. Both appear under "What's included" on the plugin's marketplace listing.